No error came back when a home solar calculator's agent was saved. Later, a homeowner's session reports a failure over a web tool setting and then sits still, and the app's code waits for a retry that never comes.

Claude Managed Agents (beta, header `managed-agents-2026-04-01`) checks `web_search` and `web_fetch` settings twice. The API validates them when an agent is created or updated, and the session checks them again when it first initializes the tool. If a previously accepted setting is no longer valid by then, the session emits a `session.error` event and returns to `idle` without retrying.

The app has to act for the session to continue. Correct the setting by updating the session's tools, then send a new `user.message`. Update the agent as well, so that later sessions begin with the corrected configuration.